`database.url` is the fallback place to find the connection string for the pre-upgrade `pg_dump` backup of self-hosted Claude Managed Agents on Kubernetes. Use it only when `migrate.database.url` isn't set; both live in the server values file, `cma-server-values.yaml`. Whichever value you take needs up to two edits before it goes after `pg_dump -d`. Remove any password, since you're prompted for it. Change any certificate path so it refers to a copy on the machine where the backup runs.